# Which request deletes a Claude user profile on your platform?

Delete User Profile, `DELETE /v1/user_profiles/{user_profile_id}`, removes one user profile per call. The method and the end of the path stay the same across the three platforms below, while the host and the credentials change.

**If you call the Claude API directly,** use `api.anthropic.com` and send your API key as a bearer token:

```bash
curl https://api.anthropic.com/v1/user_profiles/$USER_PROFILE_ID \
    -X DELETE \
    -H 'anthropic-version: 2026-10-21' \
    -H "Authorization: Bearer $ANTHROPIC_API_KEY"
```

**If you use Claude Platform on AWS,** the host contains your AWS region, and curl signs the request with SigV4, the AWS request signature, from your AWS credentials:

```bash
curl https://aws-external-anthropic.$AWS_REGION.api.aws/v1/user_profiles/$USER_PROFILE_ID \
    -X DELETE \
    -H 'anthropic-version: 2026-10-21' \
    --aws-sigv4 "aws:amz:$AWS_REGION:aws-external-anthropic" \
    --user "$AWS_ACCESS_KEY_ID:$AWS_SECRET_ACCESS_KEY" \
    -H "x-amz-security-token: $AWS_SESSION_TOKEN" \
    -H "anthropic-workspace-id: $ANTHROPIC_AWS_WORKSPACE_ID"
```

**If you use Google Cloud (Anthropic managed),** the URL names your Google Cloud project, and the bearer token comes from the `gcloud` command:

```bash
curl https://claude.googleapis.com/v1/projects/$ANTHROPIC_GOOGLE_CLOUD_PROJECT/locations/global/claudeOrganization/invoke/v1/user_profiles/$USER_PROFILE_ID \
    -X DELETE \
    -H 'anthropic-version: 2026-10-21' \
    -H "Authorization: Bearer $(gcloud auth application-default print-access-token)"
```

| Platform | Host | Credentials |
|---|---|---|
| Claude API | `api.anthropic.com` | API key as bearer token |
| Claude Platform on AWS | `aws-external-anthropic.$AWS_REGION.api.aws` | SigV4 signature with session token |
| Google Cloud, Anthropic managed | `claude.googleapis.com` | `gcloud` access token as bearer token |

The endpoint accepts `anthropic-version` and `anthropic-workspace-id` as optional string headers. All three requests above set the version header to `2026-10-21`, and the AWS request is the one that also sends the workspace header. On any of these platforms, stop sending a profile's ID before you delete that profile.